**Documentation standards of the plugin-dev skills**

The plugin-dev plugin, Anthropic's Plugin Development Toolkit for Claude Code, applies one set of documentation standards to all of its skills. Descriptions are written in the third person, in the form "This skill should be used when...". Strong trigger phrases are included so that each skill loads reliably. The text uses the imperative/infinitive form throughout, is based on official Claude Code documentation, and takes a security-first approach with best practices.